**Spotting a session that missed the server-side review**

Without server-side classifier review, a Claude Code session in auto mode can stop to ask for approval, have actions denied, or fall back to classifier requests that some accounts are billed for. On self-hosted runners, which are in public beta for Team and Enterprise plans, the log reveals whether one or more of a session's model requests lacked the review. Search it for `auto mode server check`, and look for a line ending `off reason=<reason>`. Both runner and session need v2.1.341 or later, and any release may reword that line.